Over a weekend, Hana built a personal coding assistant that handed the model a description of every available tool whenever a chat began. With five tools it worked nicely. After her team plugged in thirty more integrations, conversations had little room left almost as soon as they started.

Hana wrote what the Model Context Protocol (MCP) best practices call a naive host: an application that passes the tool definitions of every connected MCP server to the model at the start of each conversation. For a handful of tools, that design is perfectly reasonable, so her first version was not a mistake. With dozens of servers exposing hundreds of tools, however, the definitions alone can consume the majority of the context window before the model has even read the user's message. Her remedy is progressive discovery, in which the host loads full definitions into context only as needed.